An unregistered work can still be the subject of a DMCA takedown notice, but filing a lawsuit over a US work does require registration with the US Copyright Office. Statutory damages and fees turn on a further point, which is whether the registration predates the infringement. This is the position taken on registration status by `/ip-legal:takedown`, the takedown skill of the ip-legal plugin in Anthropic's claude-for-legal repository, when it identifies the copyrighted work before drafting a notice.